Most of the measured cost that prompt patterns added to Claude apps came from just two instructions. Summing every other cost-adding pattern produced about half of what those two contributed jointly. The larger of them, at +48% per case, asked Claude to check its work again; the smaller, at +39%, asked for exhaustive effort. Their wording was "verify twice" and "be maximally thorough". These numbers come from benchmark evals, so a developer who finds similar lines should test the effect on the app's own eval.